AI Fluency for Scientists (beta) on Claude Academy sets out three abilities that learners have by the end of the course. The first is getting help with the analysis of sensitive data without sharing the data itself. The second is asking for answers that can be checked, with the code, assumptions and sources shown. The third is handing off a whole workflow and then testing whether the result can be trusted.